**Why a plugin with a `bin/` directory is rejected on claude.ai**

A plugin whose folder has `bin/` at the top level is rejected when a Team or Enterprise organization tries to distribute it through organization settings on claude.ai. Repository visibility and plugin source types are also held to stricter limits there than in Claude Code. These checks come from organization sync, the process that reads the repository, so the repository and its plugin sources should be reviewed against the sync rules first and added afterward.